**Two input shapes a shell handler must accept**

Code that executes Claude's shell requests sees two kinds of input. One asks for something to be run, and the other asks for the bash session to be restarted:

```json
{"command": "ls -la *.py"}
```

```json
{"restart": true}
```

The second shape is valid without a command, since a command is required only when no restart is being requested. These are the `command` field and the optional `restart` field of the Claude API bash tool, `bash_20250124`.